**After I added `order_by=updated_at` to my Compliance API remote session list calls, the rate-limit headers started showing different numbers. What changed?**

That ordering has its own, lower limit. A remote (cloud) session list request with `order_by=updated_at` that passes the shared limit of 600 requests per minute per parent organization also counts against the limit for that order.

The `anthropic-ratelimit-requests-*` headers on these responses cover one of those two limits. They describe whichever refused the request, or, when neither refused it, the one with fewer requests left. So the values may no longer be the shared budget's. The remote session endpoints' second request budget still exists too; on a 429 from it, those headers describe the shared limit.